**Aborting a Java SDK request without the original future**

Code that holds only a future derived from an asynchronous call, rather than the call's original `CompletableFuture`, can still abort the HTTP request in flight by canceling that derived future. The Anthropic Java SDK added this on 2026-12-09 in version 3.19.0, for Java 9 and later. An async stream or pager that has not yet received its response offers another route: the request is aborted upon closing the waiting `AsyncStreamResponse` or `AutoPagerAsync`.